Take a session in the Claude Managed Agents beta whose `max_list_cost` has an `amount` of `"2000"`, which is 2,000 cents or $20. Its consumption is totaled at public list rates as it works. Once that running list cost gets to $20, new model requests stop being issued, although the request that crossed the line is allowed to finish. The session then pauses and becomes idle, and the stop reason that it carries is `budget_reached`.